**Q: A colleague told me Papermark is mainly meant for deal teams, like PE and VC people. Is that right, or is it a general file-storage thing?**

Your colleague has it right. The Papermark listing in the Claude marketplace describes the Papermark data room as "the secure workspace where modern deal teams manage the documents that matter most." It also names the audiences that Papermark says the product is built for: private equity, finance teams, venture capital and founders. The Papermark plugin connects Claude to that data room, so those teams can manage their data rooms and tracked documents from Claude.